A freelance event planner has no lawyer and doesn't know where to find one. When she tells the cold-start interview of the commercial-legal plugin (anthropics/claude-for-legal) that she is a non-lawyer without regular attorney access, the skill has Claude point her to her professional regulator. That means the state bar in the US, the SRA or Bar Standards Board in England & Wales, the Law Society in Scotland, Northern Ireland, Ireland, Canada or Australia, or her jurisdiction's equivalent. According to the skill, most offer a lawyer referral service, which is the fastest starting point, and many offer free or low-cost initial consultations. Small businesses can also turn to local law school clinics and equivalents such as SCORE mentors in the US. For individuals, legal aid organizations cover many practice areas.